**If I connect Light to Claude, I assume I can ask it about our own company policy and not just about how Light works. Is that so?**

Yes, both are covered. Light is a finance platform, and its Claude marketplace listing says that a connected user can ask Claude to answer questions from the user's company policy and from Light help articles. The tool list names `query_policy` along with two help tools, `get_help_articles` and `read_help_article`. You could ask Claude what your company policy says about a type of spending, or ask a how-to question about Light and have Claude answer from a help article.